A logistics coordinator remembers that someone settled a shipping question last month, but she cannot recall where. She checks chat, then her inbox, then the shared drive, and still wonders whether the answer sits on a wiki page she never opened.

The README of Anthropic's Enterprise Search plugin, in the anthropics/knowledge-work-plugins GitHub repository, describes this problem. It says knowledge workers spend hours every week hunting for information scattered across tools. The answer exists somewhere, in a Slack thread, an email chain, a doc or a wiki page, but finding it means searching each tool individually, cross-referencing results and "hoping you checked the right place."

The plugin sends one query to all connected tools at once, and Claude combines the results into one answer with sources attributed. She would type:

```
/enterprise-search:search [your question here]
```